Someone looking for Global instructions in a third-party (3P) Claude Desktop deployment finds them in Your Claude as of v19.9903.0 (2026-12-10), and finds the Cowork settings under Desktop app. The Quick task button, "Open as quick task," and its keyboard shortcut were taken out in that version. The relocation happened because Settings no longer had a Cowork page.